Whether you must declare web search yourself depends on which Claude product handles the work. If settings such as `max_uses`, domain lists and `user_location` sit on a `web_search` entry that you placed in `tools`, you are using the Messages API, where adding that entry is how search is provided. If search is active by default through the agent toolset, and `max_uses`, `citations` and `cache_control` are not offered for it, the product is Claude Managed Agents.